Reviewing what Claude has saved to memory shows most, but not all, of the relevant material: Claude Duet's working notes are left out of the view, and a user who wants them removed deletes their Claude Duet data instead. For the saved memory itself, people on Claude's new memory experience go to Settings > Memory in the older Settings layout, or visit Settings > Your Claude and choose "Open" beside Claude's memory.